**Preparing the SDK before a Zoom transcription bot authenticates**

Before a Linux transcription bot authenticates or joins a Zoom meeting, it sets three initialization values: `strWebDomain` becomes `"https://zoom.us"`, `enableLogByDefault` becomes `true`, and `rawdataOpts.audioRawDataMemoryMode` becomes `ZoomSDKRawDataMemoryModeHeap`. According to the Meeting SDK Linux guide in the partner-built Zoom plugin for Claude, this setup stays stable across SDK versions. The values are fields of an `InitParam` structure, which the bot hands to `InitSDK`.

```cpp
InitParam init_params;
init_params.strWebDomain = "https://zoom.us";
init_params.enableLogByDefault = true;
init_params.rawdataOpts.audioRawDataMemoryMode = ZoomSDKRawDataMemoryModeHeap;
InitSDK(init_params);
```